**Avoiding a duplicate digest in a Slack channel**

Before asking Claude Tag for a recurring digest, find out whether a teammate already scheduled one, because schedules belong to the channel. These scheduled jobs are called routines, and this question lists them:

```text
@Claude what routines do you have set up in this channel?
```

Location affects the answer. Inside a thread, the plain wording puts that thread's routines first and can omit others in the channel. From a thread, use this instead:

```text
@Claude !scheduled
```